**A folder is missing from a Cowork task started from New**

*I selected my project under New, but Claude can't see one folder. Why?*

Where an organization deploys Claude Desktop with its own model provider, a task on your computer started from **New** with a project selected can use the project's files and local folders, except a folder that:

- is on a network drive (on a Mac, on any other disk);
- is reached through a symbolic link;
- came with an import, or was added in an older Claude Desktop version, until you add it again;
- doesn't answer in a second or two.

The app tells Claude which folders are missing, unless your first message is a command such as `/compact`.